**Leftover read access after a path leaves the srt profile grant**

Dropping out of the profile read grant does not always end a path's readability in Anthropic Sandbox Runtime (srt) on Windows (alpha). If the allow written by a previous run cannot be taken off, that entry keeps the path readable. The user sees the warning `profile_stale_allow`. This case concerns paths that are absent from the exclusion list, and the grant's report files them under `staleAllow`.